Where does the consulting model go? An engineer configuring a dependency-upgrade agent for Claude Managed Agents (CMA) wants it to get advice from another model on risky version jumps, and she is searching the agent's tool list for a place to declare it.

CMA sessions support an advisor, but it is not a tool definition there. It is the `advisor` member of the agent's `multiagent` block, with the advising model's ID in `model`:

```json
"multiagent": {
  "advisor": {"type": "enabled", "model": "<advisor model ID>"}
}
```

This differs from the Claude API advisor tool (beta `advisor-tool-2026-03-01`), which is listed in a request's `tools`. The CMA advisor has no `max_uses`, `max_tokens` or `caching` options. Its advice is delivered as thread events on the session's event stream, so her code should not look for `advisor_tool_result` blocks.